**Q: Claude Code: "UTF-16LE byte-order mark (FF FE) but has an odd number of bytes". Fix?**

Ask Claude to fix the file's length with a shell command. The full Claude Code message is `File starts with the UTF-16LE byte-order mark (FF FE) but has an odd number of bytes`. The byte-order mark is the pair of opening bytes, `FF FE`, that marks the file as UTF-16 little-endian, and the complaint is about the file's total byte count being odd. The length is therefore the thing to repair. A request such as "Use a shell command to fix this file's length" covers it.